**I assumed that once the Orion plugin is added to Claude, it can see everything in our Orion and Redtail accounts regardless of my own access. Is that how it works?**

That is not how Orion describes it. According to Orion's listing in the Claude marketplace, "The plugin respects your existing Orion and Redtail permissions." The statement names both sides: your Orion permissions and your permissions in Redtail, Orion's CRM. The plugin's job is to connect Claude to Redtail and to Orion Connect, Orion's portfolio accounting solution, and by Orion's account the access rights you already have continue to apply when you work through it.